Qlik MCP, which connects Claude to a Qlik Cloud tenant through the Qlik listing in the Claude Marketplace, includes these glossary tools:

```
qlik_create_glossary
qlik_create_glossary_category
qlik_create_glossary_term
qlik_create_glossary_term_links
qlik_delete_glossary_term
```

Four of the five shown are create tools, covering a glossary, a category, a term and term links. The remaining one is a delete tool for a glossary term. The listing counts glossary terms among the governed assets that users can manage.